**Q: My first hackathon is coming up and I figured I'd record the demo in the last hour or so. Did any of the Built with Opus 4.7 winners say anything about that?**

Rene Hangstrup Møller did, and his advice was to plan real time for the demo video. "It takes way longer than you think to produce a 3-minute video," he said. He went up against the deadline of the Built with Opus 4.7 Claude Code hackathon while using Claude and Hyperframes to create and edit the video for Virtual Puppet Theater, his prize-winning interactive puppet app. He noted that many people in the hackathon Discord had warned about this and were right. His plan for a future event: "Next time, I'd reserve that entire last day just for producing the demo."